"It's a general helper, so give it the internet just in case," says the founder of a climbing-gym membership app. The developer notices that only one task, reading route-setter announcements from a known federation page, involves the web at all.

For Claude Managed Agents, a broad or open-ended job is no reason to turn web tools on. A tool gets `enabled: true` for a named need: `web_search` finds pages, and `web_fetch` reads a URL. This agent needs only the second.

```yaml
type: agent_toolset_20260401
configs:
  - {name: web_fetch, enabled: true}
  - {name: web_search, enabled: false}
```

Because the federation's site is known in advance, it goes into the tool's `allowed_domains`. If the environment's networking is `limited`, the site also goes into `allowed_hosts`, which makes it reachable from the sandbox as well.